The Cafeteria connector for Claude can report what is most mentioned for a topic among the young consumers, called Gen Next, whose answers Cafeteria collects. It returns ranked brands, products, people, shows and songs. The rankings come with two kinds of count: mention counts and unique-respondent counts. A user can filter the results by age, gender and US state, and the results depend on those filters and on the data available to the user's organization.